**Reading a Zoom co-browsing error number**

When a Zoom co-browsing integration reports 2001, the failure is a token error. A report of 9999 signals a service error instead, and any number from 1001 through 1017 is a session error. This three-way division of Zoom Cobrowse SDK error codes comes from the `zoom-cobrowse-sdk` skill, the reference skill for that SDK inside the partner-built Zoom plugin in the anthropics/knowledge-work-plugins repository on GitHub.